Which comes first after a Claude Managed Agents connection drops, the history request or the new stream? The stream does. It delivers only events emitted after it opens, so opening it before the history fetch makes the two overlap, and the history covers the period when the client was offline. The client then processes history before live events and discards any stream event whose ID it has already handled. Repeating this sequence on each connect and reconnect is called the consolidation pattern.